Excel conversations are missing from a dental-software vendor's internal transcript viewer, and Cowork conversations from two months ago no longer load. The vendor's Claude Enterprise organization has HIPAA readiness enabled, which accounts for both symptoms. In such organizations, the Compliance API local session endpoints on Claude Platform (`/v1/compliance/apps/sessions/local`, covering sessions on users' machines) return Cowork and Claude Code sessions only. Local sessions from other products, such as Claude for Microsoft 365, Claude Science, or Claude in Chrome, are not returned. Captured session content is stored for 30 days. The developer should limit the viewer's local filters to the `product_surface` values `cowork` and `claude_code`, and retrieve any transcript the viewer needs within that 30-day period.